**Skills for standardizing a production feature**

A Skill, a packaged procedure that Claude follows on the Claude Platform, lets a team standardize output across an entire feature of a production app. Consider a daily status report endpoint backed by a Skill. Every project manager who uses it gets the same structure, the same tone, and the same sections in the same order. Nobody has to copy and paste a template into a prompt, since the format comes from the uploaded `SKILL.md` file.